**Q: So a Managed Agents workflow run either finishes, fails or gets stopped. Is that how the API describes it, and is a "phase" something separate?**

Yes on both counts. In the beta Claude Managed Agents API, `BetaManagedAgentsWorkflowRunResult` describes how a workflow run ended, and it has three variants: `BetaManagedAgentsWorkflowRunResultCompleted`, `BetaManagedAgentsWorkflowRunResultErrorObject` and `BetaManagedAgentsWorkflowRunResultStopped`.

A phase is a different type. `BetaManagedAgentsWorkflowRunPhase` is an object representing a phase that a workflow run's plan declares. The result tells you the run's ending, while a phase is a part of the run's plan.